**Q: I saw a claim called `act.attested_by` for Claude Code self-hosted environment tokens. Can I use it to confirm that our identity provider vouched for the user?**

Don't build on it. In the session JWT that Claude Code places in `CLAUDE_CODE_SESSION_ACCESS_TOKEN`, `act.attested_by` is reserved for the upstream identity provider's attestation for the creating user. Expect it to be absent, and don't make your service depend on it.

Identify the creator through `act.sub` instead, which is `user:<id>` for a user or `agent:<id>` for your organization's service identity. When you need an email address, read `act.email` if the token carries it. Self-hosted environments, which run cloud sessions on infrastructure you operate, are in public beta on Team and Enterprise plans.